Putting an LLM gateway in front of the Anthropic API, or pointing `ANTHROPIC_BASE_URL` at a custom address, doesn't stop Claude Code from reporting operational data to Anthropic. Those sessions behave like sessions that call the Anthropic API with nothing in between, and all three kinds report unless someone turns reporting off. This default reporting is Claude Code's operational telemetry, and the variable that disables it is `DISABLE_TELEMETRY`.